A travel-planning bot lets Claude look up current information online. Its developer is upgrading to a newer version of that tool and expects only the version string to change.

Data retention eligibility changes too. The web search tool (`web_search` on the Claude Messages API) returns real-time results in the API response and is eligible for zero data retention (ZDR) and HIPAA readiness. From `web_search_20260209` onward, though, the tool uses dynamic filtering by default. Dynamic filtering relies on code execution, so by default these versions are not eligible for Legacy ZDR, Enterprise Frontier Safeguards ZDR or HIPAA readiness.

To turn off dynamic filtering on the newer version, add this field to the tool:

```json
"allowed_callers": ["direct"]
```

If the developer leaves dynamic filtering on, a successful response says nothing about eligibility, since the API should not be relied on to block an ineligible feature.